A city library announced new opening hours on its Facebook Page, and by Monday sixty comments were waiting. Amina, the outreach coordinator, must sort questions from complaints and answer the ones that need a response. For this job, the Facebook Posts Skills - Automations.app plugin in the Claude marketplace includes a skill named `facebook-post-community-response-triage`. Its listing says that it triages supplied comments on owned organic Facebook Page posts and drafts human-reviewed, privacy-respecting replies. Two conditions matter for Amina. The comments are ones she supplies, and they come from posts the library owns. What she gets back are drafts, which a person reviews. The skill is limited to organic Page posts and does not cover Ads, Reels or publishing, so the comments under the library's paid summer-reading ad fall outside its scope.